**Is Claude Cowork activity recorded in audit logs? I'm trying to work out whether it suits a regulated workflow that requires an audit trail.**

It isn't recorded there. Claude Cowork activity isn't captured in audit logs or in data exports, and for that reason Cowork isn't the right tool for regulated workflows that need an audit trail.

One related record exists, with a condition attached. The Compliance API does return Cowork session transcripts, but only for Claude Enterprise organizations. If your organization isn't on Claude Enterprise, you can't get the transcripts that way. The guidance to keep audit-trail workflows out of Cowork is given with this Enterprise transcript access already taken into account.